**Pulse Delivery Formats Compared**

In Anthropic's small-business plugin, the business-pulse skill has Claude give the owner a one-page business snapshot, the pulse, in chat and also as a full pulse page. The page accompanies the chat version and never replaces it. Its format comes from the `Output preference` stored in the owner's `## Business context` block, and a markdown file is never the default.

| Preference | What is delivered | Conditions |
|---|---|---|
| Visual artifact (default) | HTML page in the house style | Used by default |
| Best for skill | The visual artifact | Chosen because a pulse is scanned, not filed |
| docx | DOCX file | Same content |
| md | Markdown file | Same content |
| notion | Notion page made through the connector | Named destination, never overwriting |
| canva | Canva Doc made through the Canva connector | New design each run, named with the date; tables become lists |

When the owner prefers Notion or Canva but that tool is not connected, Claude falls back to the visual artifact and states that the missing connection is the reason.

The HTML version has a set layout. A panel for the #1 Priority sits at the top. Cash balance, month-to-date (MTD) revenue and weighted pipeline appear as stat tiles with their deltas as context lines. Each section's 🟢/🟡/🔴 rating turns into a status pill reading good, warn or critical. Watch-list risks form a table with tabular-nums amount columns, and unavailable connectors share one quiet appendix line.

Saving and sharing come separately, as a one-time offer after the pulse is presented. "Want me to save this as a file?" means a copy in the owner's drive through the Files connector if available, not a second HTML download. Posting to Slack requires that Slack be connected and that the owner confirm, because Slack write needs explicit approval. A refusal or silence ends the offer.